**What goes in `{case_id}` for Get Review Case?**

*Path says `{case_id}`. Number? Message ID? Query parameter?*

It's a string holding the ID of the compliance review case, and that ID has the form `rvc_...`. The Claude API's beta Get Review Case endpoint takes `case_id` as a path parameter, so the value is placed in the URL itself: `GET /v1/compliance/review/cases/{case_id}`. A compliance review case is a record of an organization's messages that Anthropic flagged and sent to the organization to review. The case lists those messages by ID, but the value this endpoint asks for is the ID of the case. With that ID in a shell variable named `CASE_ID`, the URL is:

```
https://api.anthropic.com/v1/compliance/review/cases/$CASE_ID
```